**If I forget a required field when calling Claude from Rust, I'll find out from an API error at runtime, correct?**

You'll find out sooner. The Anthropic Rust SDK (in beta) catches this at compile time. `MessageCreateParams::builder()` exposes one method per request parameter, and code that skips a required parameter doesn't compile, so the incomplete request is never sent.

A complete set of parameters looks like this:

```rust
let params = MessageCreateParams::builder()
    .model(Model::ClaudeOpus5_6)
    .max_tokens(1024)
    .messages([MessageParam::user("Hello, Claude")])
    .build();
```

When the compiler rejects your builder chain, a missing required parameter is one thing to check. Other parameters, such as a system prompt through `.system()`, are chained on the same builder before `.build()`.